**QuickBooks customer search and AP aging tools**

`qbo_contact_search_customer`, the Intuit QuickBooks customer search tool, takes a parameter named `customer_name`, not `query`, according to the connector notes in Anthropic's small-business plugin. The same notes cover `qbo_accounting_get_ap_aging_summary`, the accounts payable (AP) aging summary: it nets vendor credits into buckets and reports negative overdue totals. The plugin's instruction is to read `qbo_accounting_get_ap_aging_detail` instead, leaving `transaction_type` unset, and to bucket the rows from that detail.